**A contractor left our project but is staying at the company. Do I delete the user to get them out of the project's group?**

No. In a Claude Enterprise organization, `DELETE /v1/organizations/users/{user_id}` removes the person from the organization itself. To take them out of one group, call the Admin API's group membership endpoint:

```http
DELETE /v1/organizations/rbac_groups/{rbac_group_id}/members/{user_id}
```

The request needs an Enterprise Admin API key with the `write:rbac_groups` scope. Check the group's `source_type` before you send it. A value of `scim` means your identity provider provisioned the group and owns its membership, which the API cannot change. For a `scim` group, remove the contractor in the identity provider instead.